**When a user moves to our small mobile view, Claude's replies must shrink. How do I ask for that in Python and keep my prompt cache?**

Keep the stable prompt in top-level `system`, marked cacheable with `cache_control`, and put the new rule in a system-role entry after the newest user turn. The cached prefix is preserved because `system` doesn't change. With the Anthropic Python SDK:

```python
response = client.messages.create(
    model=MODEL_ID,
    max_tokens=16000,
    system=[{"type": "text", "text": STABLE_SYSTEM, "cache_control": {"type": "ephemeral"}}],
    messages=history + [
        {"role": "user", "content": user_message},
        {"role": "system", "content": "Terse mode enabled - keep responses under 40 words."},
    ],
)
```

Here `history` holds the earlier turns and `STABLE_SYSTEM` is your fixed prompt. `MODEL_ID` must be a model that supports mid-conversation system messages; others return a 400.